**Confirming that every cluster or host handles a call**

One successful tool call may not be enough to verify a Claude Enterprise MCP tunnel that spans several clusters or hosts. Unless your procedure specifies which install to test, make the call again and again until a fresh log line has appeared on all of them. For an install newly added to a tunnel that already exists, the test is finished once that install itself has logged status `200` or `202`. The evidence is a `request completed` line in the install's `mcp-proxy` log.